**`wait` is an unknown tool to the tool runner**

The wait tool is part of async tools, the Messages API feature that lets Claude keep working during a slow tool call. Anthropic's SDK tool runner (beta), which runs tools and sends back results automatically, doesn't support that feature. Should Claude call the wait tool in a runner-driven loop, the runner replies with the error it uses for any tool it doesn't know, such as:

```
Error: Tool 'wait' not found
```

A second limit applies too: no tool function under the runner can return a result saying the tool is still running.